**My Claude Managed Agents session budget has `"amount": "25.00"` and the create call is rejected. Isn't the amount just dollars?**

It's cents. `max_list_cost.amount` takes minor units of the currency, written as an integer string that is greater than 0 and has no leading zeros. Decimal forms such as `"25.00"` are rejected. For $25.00 send `"2500"`; `"50"` would be fifty cents. In Python the budget value looks like this:

```python
budget={
    "type": "limit",
    "max_list_cost": {"amount": "2500", "currency": "USD"},
}
```

The field is a string so that float rounding never touches the value. Check the currency as well: `max_list_cost.currency` is an uppercase ISO-4217 code, and `USD` is the only one supported.